**Background bash tasks and the 5GB output limit in Claude Code**

Background bash tasks, the shell commands that Claude Code runs in the background, became subject to an output limit in version 2.1.77 on March 17, 2026. A task whose output exceeded 5GB was killed from that release on. The purpose of the change was to prevent runaway processes from filling the disk.